**Q: I'm torn between stdio and HTTP for my server, and I'm also unsure how to name things. Is there one document in the mcp-builder skill that handles both?**

There is: the MCP Best Practices guide. Anthropic's mcp-builder skill describes it as universal guidelines for MCP (Model Context Protocol) and files it under the core documentation to load first. It covers five areas:

- server and tool naming conventions
- response format guidelines (JSON vs Markdown)
- pagination best practices
- transport selection (streamable HTTP vs stdio)
- security and error handling standards

Both of your questions fall within it, under the first and fourth items. For transport, the skill's recommended stack is streamable HTTP for remote servers and stdio for local servers.